Zero data retention (ZDR) is one of the data handling statuses listed for Claude Platform features, and for Managed Agents outcomes the status is "Not eligible." Outcomes, a beta feature, let a Claude Managed Agents session iterate toward a result that a grader checks against a rubric. There is a single exception to the ZDR status: self-hosted Managed Agents under Legacy ZDR. Sessions are stateful resources, with transcripts that remain until they are deleted.